**Troubleshooting: per-user counts look wrong in a Cowork OpenTelemetry dashboard**

This entry applies to Cowork monitoring, the OpenTelemetry event export available on Team and Enterprise plans. Sessions on a user's computer need Claude desktop app version 1.1.4173 or later.

*Symptom: the dashboard shows more users than the organization has.* Check whether the query counts distinct `user.id` values. That attribute is described as an anonymous device/installation identifier, but a cloud session fills it with a random value that comes from neither the account nor the device. The value can change whenever the session stops running and resumes, so a single cloud session can contribute several `user.id` values. Group cloud events by `user.account_uuid` instead.

*Symptom: some cloud events belong to no user.* The query probably groups by `user.email`. Cloud sessions can omit that attribute, for example when a scheduled task runs in the cloud. The fix is the same: switch the grouping key to `user.account_uuid`.

*Symptom: event users don't match account IDs from Anthropic admin APIs.* Match on `user.account_id`. It carries the account ID in the tagged format that those APIs use, for example `user_01BWBeN28...`. Only first-party deployments send it.

*Symptom: `organization.id`, `user.account_uuid`, `user.account_id` and `user.email` are all missing.* This is the expected result on a third-party deployment, where the four account attributes are absent. Read the signed-in user's identity from `enduser.id`, which is a resource attribute. The `process.owner` resource attribute, standard OpenTelemetry process metadata holding the operating-system login name, is also there, as it is on every deployment.